**Minutes: Architecture Meeting on the Museum Catalogue Project**

*Item 1: the caption job.* The museum holds 6,000 object records, and each one needs the same treatment: Claude looks up related records, then drafts a caption. Priya has built this on the Messages API of Claude Platform. Tomas pointed out that a large job repeating one step over many items has a second possible home, Claude Managed Agents. The group listed the two trade-offs of that route. Managed Agents is in beta, and the records would have to reach it as uploaded files or through a mounted GitHub repository. The records currently sit on a shared drive, so someone would have to upload them or commit them to a repository. Decision: keep Priya's version and note Managed Agents as the alternative.

*Item 2: what the alternative would look like.* Tomas said that the caption job fans out, so a Managed Agents version could use dynamic workflows. Asked for a definition, he explained that in a dynamic workflow many agents work through the pieces of a job in phases. The feature is meant for work that fans out and for work that needs a team of agents. Lena asked what has to be set up in advance. Tomas answered that every agent in a run uses tokens, so the session needs a budget.

*Item 3: the research assistant for curators.* Unlike the caption job, this one is an agent. For an agent, Claude Managed Agents is the default surface, so the group starts from there. Lena raised the exception: Managed Agents is not offered on every platform.

*Actions.* Lena checks whether Managed Agents is available on the platform the museum uses. Tomas proposes a session budget in case the caption job moves to dynamic workflows.